You might hold the Admin role in the Claude Console while a teammate administers the company's AWS account. Linking still works: you handle the Verification Portal, and your teammate receives the setup commands from you and runs them in AWS. Forwarding commands to the cloud admin applies to Google Cloud and Azure too. To display the AWS ones, click **Or use the AWS CLI** in the portal.